**Q: Is it true the company behind Devin was one of the first to use Anthropic's March 2025 caching changes? What did they say about them?**

Yes. Anthropic named Cognition, an applied AI lab and the maker of Devin, a collaborative AI teammate for engineering teams, as an early user of the token-saving API updates announced on March 13, 2025. Scott Wu, Cognition's co-founder and CEO, said: "Prompt caching allows us to provide more context about the codebase to get higher quality results while reducing cost and latency. With cache-aware ITPM limits, we are further optimizing our prompt caching usage to increase our throughput and get more out of our existing rate limits." ITPM stands for Input Tokens Per Minute, a limit that prompt cache reads stopped counting against for Claude 3.7 Sonnet on the Anthropic API.